**Q: I've built function calling with other APIs. Does the Claude Academy API course go past a single tool call?**

It does. In "Building with the Claude API", the module called "Tool use with Claude" starts with an introduction and a project overview, then teaches tool functions, tool schemas, handling message blocks and sending tool results. After those basics it covers multi-turn conversations with tools, implementing multiple turns, using multiple tools and fine-grained tool calling. Two lessons deal with specific tools: the text edit tool and the web search tool. The module closes with "Quiz on tool use with Claude".